# A Claude batch still running after the first hour

An hour has passed and a batch of Claude requests has not finished. This alone is not an expiry, since finishing within 1 hour is what most batches do, and the system processes each one as quickly as possible. Current demand, together with your own request volume, can slow things down. The deadline to watch is 24 hours, because batches that have not completed processing by then expire, and a slowdown can raise the number of requests affected. These timing rules apply to the Message Batches API.